Adaptive thinking is the only thinking mode on Claude Fable 5 and Claude Mythos 5, and it is always on. Turning thinking off with the following setting is not supported on either model:

```
thinking: {"type": "disabled"}
```

Two other request patterns are also unsupported: manual extended thinking budgets and assistant prefill. Each of those two returns a 400 error from the Claude API on `claude-fable-5` and `claude-mythos-5`.